`TryPickContentBlockDelta` and `TryPickText` work together in the Claude API C# SDK to extract streamed text. The first is called on a `RawMessageStreamEvent` and succeeds for a content block delta, an incremental update to a block of content. The second is called on `delta.Delta` and succeeds when that update is text, which is then read from `text.Text`.

```csharp
if (streamEvent.TryPickContentBlockDelta(out var delta) &&
    delta.Delta.TryPickText(out var text))
{
    Console.Write(text.Text);
}
```